The `←` hint in the prompt footer of a regular `claude` session shows how many background agents are waiting on you, in a form such as `← 2 agents`. Claude Code added this count in v2.1.205. Third-party providers still showed the plain `← for agents` form until v2.1.210, when the needs-input count began appearing on every provider. The waiting sessions are listed in agent view, which is in research preview.